**Comparing workflows and agents for Claude API projects**

Three kinds of workflow, parallelization, chaining and routing, each have their own lesson on Claude Academy. The lessons then shift to agents, covering agents and tools and environment inspection, and end by setting workflows against agents. A developer weighing those two approaches can study both in the "Agents and workflows" module, near the end of the course "Building with the Claude API."